Kwame, a graduate student, rereads his notebook and finds a wall of text: one paragraph runs twelve sentences, most are passive, acronyms appear unexplained, and nothing marks where one step ends and the next begins.

The cookbook-audit skill in the anthropics/claude-cookbooks repository, which audits Anthropic Cookbook notebooks against a rubric, lists writing-quality guidelines that address each problem:

- Clear, concise explanations
- Active voice preferred
- Short paragraphs of 3-5 sentences
- No jargon without a definition
- Headers to break up sections

Working through the list, Kwame splits the long paragraph into three paragraphs of four sentences each, rewrites passive sentences in active voice, defines each acronym where it first appears, and adds a header above every step.